After filming a short clip of a lentil soup, a food blogger wants a single post on Pinterest tomorrow morning. He has the video and the details of the recipe, and he wants to read the wording before it goes live.

The component for this job is create-pin, part of the MakeBox for Pinterest plugin for Claude. It writes one Pinterest Pin, which may be an image, a carousel or a video, and it works from the user's facts and media. The order of steps is set out in the plugin's listing: create-pin writes the Pin, shows it for approval, and then either publishes it now or schedules it through MakeBox for Pinterest. The blogger supplies his clip and recipe details, reviews the Pin that is shown to him, approves it, and chooses scheduling because he wants it out tomorrow.